**User profile**

A user profile is a record in the developer's own Claude organization that stands for one of the developer's customers. In Linked billing, a beta Claude API feature, it is what gets connected to the customer's Claude organization so that requests can be billed there. A profile that already exists can be linked, unless it is archived. Linking leaves the profile's ID and its usage history unchanged.